**`resumption` in the Anthropic Python SDK tool runner (beta)**

`resumption` is a beta feature that changes how the tool runner from `client.beta.messages.tool_runner()` handles paused turns. When it is enabled and a message stops with `pause_turn`, the runner sends that pause's token. If there is no token, the runner disables `resumption`. Under the `resumption-2026-10-08` beta, tool calls that appear before a `fallback` block are not run by the runner.